`claude-opus-5-6` and `claude-sonnet-5-6` (Claude Opus 5.6 and Claude Sonnet 5.6) are exceptions to extended output, the Message Batches API beta that raises `max_tokens` to 300,000. With either model, a batch request for more than 128,000 output tokens fails, and including the `output-300k-2026-03-24` header does not change that. The error is not always visible at submission: it might surface only when the batch ends. Claude Opus 5.5 is an example of a model that can use the higher cap.